Private offers for Claude Platform on AWS involve three parties. Your Anthropic account representative is the contact for the terms. The AWS Console looks up any offer associated with your account when you sign up on the Claude Platform on AWS service page, then prompts you to accept it. AWS Marketplace is where acceptance takes place. Discounts cannot be applied retroactively to usage incurred before that acceptance.